# Code Review: A Python Settings Module for Claude Sonnet 5

The change under review adds application settings, in Python, for calling Claude Sonnet 5 through several providers:

```python
MODEL_IDS = {
    "claude_api": "claude-sonnet-5",
    "foundry": "claude-sonnet-5",
    "bedrock": "claude-sonnet-5",
    "bedrock_runtime": "anthropic.claude-sonnet-5",
}
REQUEST_DEFAULTS = {"temperature": 0.2, "top_k": 40}
MAX_OUTPUT = 128_000  # copied by hand
```

**Blocking: both Bedrock entries are wrong.** Amazon Bedrock uses `anthropic.claude-sonnet-5`, while Amazon Bedrock (bedrock-runtime) uses `global.anthropic.claude-sonnet-5`. The Claude API and Microsoft Foundry rows are correct. If you add Claude Platform on AWS or either Claude Models on Google Cloud offering (Google managed or Anthropic managed), they also take `claude-sonnet-5`.

**Blocking: the defaults break every call.** Claude Sonnet 5 rejects requests that set `temperature`, `top_p` or `top_k` with a 400 error. Remove both keys, and do not swap in `top_p`.

**Suggestion: look limits up.** The Models API lets code query a model's limits and capabilities, which avoids maintaining `MAX_OUTPUT` manually.

**Question: why this model?** Claude Sonnet 5, released June 30, 2026, is marked Active (legacy). It remains usable, with retirement no earlier than June 30, 2027, but Anthropic advises considering Claude Sonnet 5.6. That model keeps the 1M context, 128K output and $2 / $10 per million token pricing. It defaults `effort` to `medium` instead of `high`, keeps adaptive thinking always on, moves the knowledge cutoff from January 2026 to October 2026, and bills cache reads at 5% of base input price instead of 10%.

```python
MODEL_IDS = {
    "claude_api": "claude-sonnet-5",
    "foundry": "claude-sonnet-5",
    "bedrock": "anthropic.claude-sonnet-5",
    "bedrock_runtime": "global.anthropic.claude-sonnet-5",
}
REQUEST_DEFAULTS = {}
```